**Worked Example: The Okonkwo Mechanical Digest**

The digest format reference of the inbox-manager skill, part of Anthropic's Small Business plugin, illustrates its email digest with a made-up company, Okonkwo Mechanical. The headline is "63 emails since yesterday. 4 need you."

Needs-you items come first and are ranked by consequence, because a chronological list would bury the one that matters. Each states the ask and the cost of waiting:

```
1. Bexar County — mechanical license renewal, USD 340, expires Friday.
   Needs your signature. Missing it stops three active jobs.
```

Drafted replies come next. The format calls for the sender and a one-line summary of each reply, with similar ones grouped, as in "2 supplier confirmations (Ferguson, Johnstone)".

Three items are handed off to other skills. An invoice and a statement go to ap-processor, and a web inquiry goes to speed-to-lead:

```
HANDED OFF — 3
   Ferguson invoice #88214, USD 1,847 → ap-processor — staged with your other
      bills; say "process my bills" to review
   Sid Harvey statement, USD 612 → ap-processor — same payment run as above
   Web inquiry, Alamo Heights homeowner, 11:40pm → speed-to-lead — first
      reply drafted there, waiting on your approval
```

These lines give more than a skill name. The format requires each to say what happens next, meaning where the item now sits and what the owner says to pick it up, since a handoff line the owner can't act on is a dead end.

Two threads that a colleague already answered appear under "Covered by someone else," one line each and with no draft written, such as "Corley reschedule — Teresa confirmed Friday".

After a count of handled mail, the digest ends on its approval prompt, a single question with two answers rather than three: "Send all 11 drafts, or review them one at a time?"